A small team building an invoice-sorting agent for an accounting app argues about where the agent's commands should run. One engineer wants to use the company's own servers, and another asks who would then keep that machine locked down.

In Claude Managed Agents (beta, header `managed-agents-2026-04-01`), the answer follows from where the agent's tools run. The sandbox is the place where those tools execute. With a cloud environment, Anthropic secures the sandbox. With a self-hosted sandbox, the team secures it and is responsible for both isolation and hardening.

The recommended choice is a cloud environment, unless tools must run on infrastructure the team controls. If the accounting team has no such need, it creates its environment with `"type": "cloud"` in the config. If it does self-host, it should assign isolation and hardening to its own engineers as part of the project.